Two hops separate your application from the model when Claude Managed Agents is self-hosted, and each hop has its own credential. On the first, from application to your server, the server API key authenticates the request. On the second, from your server to the inference provider, the server presents a credential that it holds itself. That second one is the inference credential, and a Claude API key is one example of what it can be.